On Monday morning, an online bookstore finds that its inventory agent's notifications have been switched off since Saturday. The developer asks whether the shutdown is permanent and whether the weekend's messages will come back.

Claude Managed Agents (beta) automatically sets a webhook endpoint to `disabled` in three cases: it returns a `3xx` redirect, its URL resolves to a non-public IP address, or deliveries fail continuously for a sustained period. The `disabled_reason` value identifies which one applies.

All three can be undone. Fix the underlying problem, then re-enable the endpoint in the Claude Console, unless it has been replaced with a new endpoint. The weekend's events are a different matter, since anything emitted while the endpoint was disabled is not replayed. The bookstore rebuilds its view by listing or fetching the relevant resources through the API.